**Value formats in `org_data_residency_updated` entries**

`previous_value` and `current_value`, found in the `updates` entries of an `org_data_residency_updated` activity from the Compliance API (`GET /v1/compliance/activities`), take a format that depends on the entry's `type`. For `allowed_inference_geos`, each is a comma-separated list of geo codes such as 'global,us', or the literal 'unrestricted'. For `default_inference_geo`, each is a single geo code.

```json
{
  "type": "allowed_inference_geos",
  "previous_value": "unrestricted",
  "current_value": "global,us"
}
```